**After I archive an MCP tunnel certificate with the Admin API, do I get anything back, or is the response empty?**

You get the certificate back. The Claude Admin API's Archive Tunnel Certificate endpoint (`POST /v1/organizations/tunnels/{tunnel_id}/certificates/{certificate_id}/archive`) returns a `BetaOrganizationTunnelCertificate` object. An example 200 response looks like this:

```json
{
  "id": "tcrt_01JmWq4ZxnBvR7tKpY2sLdH9",
  "archived_at": "2024-11-01T23:59:27.427722Z",
  "created_at": "2024-10-30T23:58:27.427722Z",
  "expires_at": "2024-10-30T23:58:27.427722Z",
  "fingerprint": "9f86d081884c7d659a2feaa0c55ad015a3bf4f1b2b0b822cd15d6c15b0f00a08",
  "tunnel_id": "tnl_01Hx9Kp2RtQvMn3sWbYdLcF8",
  "type": "tunnel_certificate"
}
```

The example includes the certificate's `id`, the `tunnel_id`, a `fingerprint`, three timestamps (`archived_at`, `created_at` and `expires_at`) and `type` set to `"tunnel_certificate"`. The endpoint is beta and deprecated, and `/v1/tunnels` on the Claude API supersedes it.